**Where does Claude Code store my permanent "don't ask again" approvals? I use git worktrees and often launch from subfolders, so I want to know whether they carry over.**

They do carry over. When the approval is the permanent kind, such as one for a Bash command or a WebFetch domain, Claude Code writes the rule to `.claude/settings.local.json` at the root of the git repository. Worktrees are resolved to the main checkout. The rule then applies to future sessions anywhere in that repository, including those started in subdirectories and in worktrees. Two caveats apply. In some cases, such as outside a git repository or on Windows, Claude Code doesn't use the repository root. File-modification approvals aren't written to this file and last until the session ends.